Claude's error for a refused Google token exchange doesn't state Google's reason. With a Google Cloud identity connection in Claude Tag, that reason can appear on the Google side instead, provided Data Access audit logs were enabled beforehand. Be careful with an empty result: some refused exchanges are never logged by Google, so a token may have been sent even though nothing was recorded. The place to look is the Security Token Service entry, which is the record of the exchange.